Luis manages a small design studio. A Claude Code plugin he approved months ago now has a feature that needs more access than he first granted, and he also wonders what happens when his login grows old.

The authentication reference in the plugin-dev toolkit's mcp-integration skill addresses both cases for MCP (Model Context Protocol) servers that use OAuth. The permissions a user grants are called scopes, and the server determines them. A user may need to re-authorize to gain new scopes, and the server's documentation is the place to check which scopes are required. Luis should therefore read that documentation and expect that he may have to authorize again.

Expiration asks less of him. When a token expires, Claude Code refreshes it automatically. If that refresh fails, Claude Code prompts him to re-authenticate.